All customers of a golf tee-time finder share one long-running browser on the app server. The developer configured every check the library offers and considers the security work finished.

Those checks cover half the list. The browser toolset, in beta in Anthropic's Python and TypeScript SDKs, has six safety steps, and three of them fall to the driver (the code that operates the browser) and the deployment, not to the SDK:

1. Intercept requests in the driver, and check each one with the same rules as the URL policy.
2. Put egress policy on the container, so the network blocks what the driver can't see.
3. Isolate the browser host in a dedicated container or VM for each session.

For the tee-time finder, the third item means replacing the shared browser with one container or VM per session.